Tenants' associations use a small nonprofit tool whose agent turns meeting minutes into a Word handout and a PDF flyer. The agent definition lists the ready-made document abilities that it used on hosted Claude Managed Agents, and the nonprofit's self-hosted server refuses that definition.

Those abilities are the prebuilt skills `docx` and `pdf`. On a self-hosted Claude Managed Agents server, none of the four prebuilt skills (`docx`, `pdf`, `pptx`, and `xlsx`) is available, and an agent that names one is refused.

Custom skills, which you upload yourself, do work. The developer takes these steps:

1. Get the source of each needed skill from https://github.com/anthropics/skills.
2. Upload it to the self-hosted server as a custom skill.
3. Change the agent so that it uses the custom skills and no longer names the prebuilt ones.